**The Test Stage in Anthropic's AI-Native Development Lifecycle**

Continuous integration (CI) is the stage where a proposed code change, submitted as a pull request (PR), is tested and reviewed. Anthropic Deputy CISO Jason Clinton wrote on July 21, 2026 that, in his experience, this stage quickly becomes the most painful bottleneck for a team moving to AI-native engineering. Once most Anthropic developers used agentic coding tools and ran several agents at a time, the team could move only as quickly as humans could review code.

Anthropic answered by pairing agentic reviews with deterministic ones and reserving human review for regulated or truly critical code. Opening a PR triggers several review agents automatically. Each has one narrow focus and uses retrieval-augmented generation (RAG) for extra context and memory of past incidents. Clinton considers this much more effective than a single mega-prompt or super security agent: the agents do not share biases and blind spots, the other reviewers can catch one that errs or is compromised, and effort is not spread too thinly.

Agents do not merge to production unchecked. Anthropic tiers its codebase by risk and decides deliberately which parts to automate, and entire codebases have strict human approval processes. Where Claude reviews and merges code, each approval is logged with its signals and reasoning, and humans examine a risk-weighted sample.

Clinton's enduring principle for the stage treats automated review as a different type of risk, controlled through multiple gates and agents with separate context windows. Humans remain in the loop, though their position may vary with the codebase.

Pipeline breakage is also handed to agents. Claude Tag is Anthropic's first responder for CI/CD failures. Clinton cites CircleCI's Chunk, an autonomous agent built on Claude, which resolves CI/CD maintenance issues and validates its fixes before a human sees them; that approach doubled the rate at which agent tasks became completed pull requests.